Otter is an AI Meeting Assistant, a product that processes workplace meetings and turns what was said into usable material. Anthropic's Claude Platform case study on the company describes how Otter pairs Claude with AI models that Otter developed itself. Working with both, the product performs three jobs automatically: it writes summaries of discussions, it picks out the action items that came up, and it extracts insights from the conversation.